Creating a container for agent memories on Amazon Bedrock with Terraform takes very little configuration: the store must have a name, and it may also have a description of its contents. With the Anthropic Terraform provider, those two values go in the `name` (required) and `description` (optional) arguments of an `anthropic_beta_bedrock_memory_store` resource, where `<label>` stands for the resource's label in the configuration.

```terraform
resource "anthropic_beta_bedrock_memory_store" "<label>" {
  name        = "..."
  description = "..."
}
```